**My plugin zip downloads fine, but the install still fails. Are there limits on what's inside the archive?**

Yes. After Claude Code downloads the zip for a plugin with an `archive` source, it applies extraction limits that are separate from the download limits. The install fails when the zip exceeds any one of them:

- **Entries:** 100,000 files and directories
- **File size:** 512 MiB for any one file, uncompressed
- **Total size:** 1 GiB uncompressed
- **Compression ratio:** uncompressed content 50 times the size of the zip

The ratio limit can catch small archives too. A 2 MiB zip that expands to more than 100 MiB exceeds it while staying well under the total size limit.